The owner of a family-run guesthouse likes the idea of handing her search advertising to an AI agent, but one worry holds her back. Could it start a campaign and spend her money before she has even looked at it?

Adspirer Search Ads, a plugin on the Claude marketplace for Google Ads and Microsoft Advertising (Bing Ads), states its answer in its listing: "You set the strategy and approve the moves — new campaigns start paused, so nothing goes live without you." The mechanism is the paused state. A campaign that Adspirer creates begins paused, which is the listing's basis for saying that nothing goes live without the user. The roles are divided accordingly. The guesthouse owner decides the strategy and gives approval, while the agent plans, launches and runs the campaigns.